No error event and a clean close do not prove that a streamed Claude API response ran to completion. A safety classifier may have cut it short, and that case ends the stream in the normal way. Nothing earlier in the stream carries the stop reason, since it comes last. A handler that inspects the stop reason after the final events can tell a finished answer from a streaming refusal, which the Messages API reports as `stop_reason` `"refusal"`.